A newly announced preview feature looks perfect for a genealogy app's record-matching pipeline. The team already uses its own encryption key on Claude Platform, and the developer is ready to tell colleagues that the preview's data will be protected the same way.

That claim needs checking first. Customer-managed encryption keys (CMEK) might not cover a beta or research preview feature unless it appears in the CMEK coverage listing for Claude Platform. Some early features do appear there: Claude Managed Agents (beta), memory stores (beta), and dreams (research preview) are listed as encrypted with the customer's key. An unlisted one should not be assumed to be covered.

A second caution applies to the list of features that CMEK turns off or changes. That list is not exhaustive, and a team should review it together before setting up CMEK.